A default stop request for a self-hosted Claude Managed Agents session (beta) does not finish at once, because it waits on the worker. Detection happens when the worker sends its next lease heartbeat, after which in-flight tool calls for the session are canceled and the worker confirms that it has shut the session down. Until then the work item's state reads `stopping`, and afterward it reads `stopped`.